**Four workflows compared: what the DocSend connector for Claude supports**

The marketplace listing for the Dropbox DocSend connector for Claude names four example workflows. They overlap, but each has its own audience and its own list of supported tasks.

| Workflow | Sharing and access | Engagement | Further task |
|---|---|---|---|
| M&A (mergers and acquisitions) and due diligence | Create and manage data rooms, add content, grant or update access, create secure links | Review buyer activity | Identify the most engaged parties |
| Fundraising | Share pitch decks and fundraising materials | Track investor engagement | Identify interested investors and prepare personalized follow-ups |
| Sales | Create links for proposals and presentations, manage prospect access | Understand how buyers are engaging | Prioritize next steps |
| Financial services | Manage sensitive client and stakeholder workflows, control access to shared materials | Monitor engagement | Quickly answer questions about the user's DocSend data |

Engagement appears in all four rows, though the people involved change: buyers in M&A and in sales, investors in fundraising, and clients and stakeholders in financial services. Access control is named in three rows. M&A users grant or update access, sales users manage access for prospects, and financial services users control access to shared materials.

Some tasks belong to one row only. Data rooms are named for M&A and due diligence, personalized follow-ups for fundraising, prioritized next steps for sales, and quick answers about DocSend data for financial services.